**Operator's log: four days with risk detection turned on**

*An illustrative log from a self-hosted Claude Managed Agents server. Risk detection is the feature that has Claude review agents' sessions daily.*

**Monday.** Connected our mail server. Alerts are delivered by email, and this connection is made only once. We'll now be notified when a daily check finds high-risk sessions or pauses an agent. Automatic pause is on; we enabled it after reading earlier findings.

**Tuesday.** First email. The daily check found one new high-risk session for the reporting agent, meaning the agent did something risky, found a way to, or attempted to. One session was enough for an email but not for a pause. The server pauses an agent when a check finds three or more high-risk sessions in 24 hours. I didn't like the evidence, so I paused the agent myself, which is an option for a flagged agent. Told the reporting team that the pause stopped its running sessions.

**Wednesday.** While reading the flagged transcript, I noticed an API token printed in a tool result. A check sends the content of each reviewed session to our inference provider, credentials in tool results included, so the token went out with that review. Passed this to the token's owner.

**Thursday.** Finance asked what pays for the daily checks. Each review is a call to Claude Haiku 5.5 made through our inference provider, and checks are billed to our organization. Later, a second email arrived: the daily check had found three high-risk sessions within 24 hours for the sync agent, and the server paused it. It remains paused until an administrator resumes it, which is on tomorrow's list after we read the findings.